`.credentials.json` is the unencrypted file in which Claude Desktop on third-party (3P) keeps OAuth tokens from plugin-server sign-ins made outside **Code** on Windows and Linux. It sits under `plugin-mcp-auth/` or `connectors/*/plugin-mcp/` in the application-data directory. On macOS the tokens go to the login keychain, and to this file only if the keychain rejects the write. On every platform, any program running under the user's OS account can read them. A sign-in made in **Code** puts its tokens in Claude Code's own credential store instead.